A finance director at a regional retailer has connected her ledger to Claude and loaded her templates into a project, Claude's space for reusable files and instructions. She wants evidence of quality before her team relies on it. A good first task draws on those sources and is easy to check. Variance commentary for one cost center fits well, provided she picks a month that is already closed and for which she knows the reason behind each variance. She can then compare Claude's explanations with what she knows happened. One precaution applies: the approved commentary for that same month stays out of the project during the test. She opens a chat in the project and asks for the draft, naming her month, cost center, and threshold.